**Scoping Memo: What a Compliance API Sandbox Can Demonstrate**

A sandbox exercises the endpoints that its organizations and keys can reach, so the setup follows from the claims to be tested.

**Claim: the integration reads the Activity Feed.** An eligible standalone Claude Console test organization and a new Admin API key cover this without any Claude Enterprise organization.

**Claim: the integration exports chats, files, projects, and sessions.** These endpoints need a Compliance Access Key. Testing them together with the feed requires a Claude Enterprise sandbox organization linked to a Claude Console organization under one parent. An Anthropic representative sets up the first, and on an existing Claude Enterprise organization the primary owner can enable the Compliance API directly in claude.ai. The customer creates the second at `platform.claude.com` with the same email address. The primary owner then links them with **Merge organizations**, found on the Organization and access page under **Organization settings** in claude.ai.

**Claims to leave out of the plan.** Some outcomes lie outside the API's coverage, and a test expecting them would fail:

- *Thinking blocks or tool definitions in a transcript.* Neither local sessions (on users' machines) nor remote sessions (in the cloud) include them.
- *A complete record of device activity.* A local session is captured only as its requests reach the Claude API.
- *Sessions under zero data retention.* These are excluded.
- *Recovery after deletion.* Content hard-deleted through the Compliance API, chat content deleted by users in claude.ai, deleted remote sessions, and content removed by the retention policy are unrecoverable.

In place of a recovery test, the plan should verify that export finishes before deletion occurs.